More vulnerability reports will reach open-source maintainers because of AI-assisted scanning, Anthropic predicts, and valuable findings will be mixed with automated noise. Maintainers can separate them more easily with a clear intake process, which also shows good-faith reporters that their work will not go to waste. Anthropic's article "Preparing your security program for AI-accelerated offense" recommends publishing a SECURITY.md file for this purpose, naming the contact and describing what to expect.